**How to retrieve Claude in Chrome session transcripts through the Compliance API**

This procedure covers a beta feature that Anthropic announced in its changelog on September 18, 2026. Claude in Chrome is Claude used in the browser, and Anthropic says that the feature lets this browser work join Cowork and Claude Code in the same compliance review.

1. **Confirm the account type.** The beta is offered to Claude Enterprise organizations, so check first that yours is one.

2. **Take your existing key.** Anthropic directs organizations to use the Compliance Access Key that they already have.

3. **Check the scope.** The key is used with this scope:

```
read:compliance_user_data
```

4. **Call the local session endpoints.** These are the Compliance API endpoints that the September 2026 change extended. In addition to what they returned before, they now give back transcripts of Claude in Chrome sessions.

5. **Bring the transcripts into the review.** Once retrieved, the records of browser sessions can be examined as part of the compliance review that covers Cowork and Claude Code, which is the use that Anthropic describes for them.

The changelog addresses the feature to compliance teams and lists it under the Security and Legal departments. Its status at announcement was beta, and that condition applies to every step above.